Async tools in Claude Managed Agents, the beta feature that lets an agent continue working while its tool calls run, are not eligible for zero data retention (ZDR). There is one exception: self-hosted Managed Agents under Legacy ZDR. Managed Agents sessions are stateful resources, and a session's transcript persists until you delete it.